`agent_id` is an optional string query parameter of `GET /v1/deployments`, the List Deployments endpoint in the Claude API's Managed Agents beta. It filters the results by agent ID, so the response contains only the deployments of the agent with that ID. The request below limits the list to the agent `agent_011CZkYpogX7uDKUyvBTophP`.

```bash
curl "https://api.anthropic.com/v1/deployments?agent_id=agent_011CZkYpogX7uDKUyvBTophP" \
    -H 'anthropic-version: 2026-10-21' \
    -H 'anthropic-beta: managed-agents-2026-04-01' \
    -H "Authorization: Bearer $ANTHROPIC_API_KEY"
```